**Exit conditions for the interrupt-and-check loop**

The interrupt-and-check loop ends unfinished turns after you unpause an agent on a self-hosted Claude Managed Agents server: send `user.interrupt`, then read the status and events. Repeat until the session is `idle` and no `session.thread_status_running` event is newer than the last interrupt. Also stop if the session is `idle` and its newest `session.status_idle` event has a `stop_reason.type` of `budget_reached`. Start applications and workers again after the last session.